**Test plan: pause handling in a Java client for Claude Managed Agents**

*Scope.* The code under test reads a Managed Agents session's event stream with the Anthropic Java SDK (`client.beta()` API) and answers tool calls that have paused for a decision. In the excerpt, `confirm` sends the tool confirmation event and `approve` is the team's own decision function.

```java
var ask = Optional.of(BetaManagedAgentsAgentEvaluatedPermission.ASK);
// inside the event loop
if (event.isAgentToolUse()) {
    var call = event.asAgentToolUse();
    if (call.evaluatedPermission().equals(ask)) confirm.accept(call.id(), approve(event));
} else if (event.isSessionStatusIdle()) {
    if (!event.asSessionStatusIdle().stopReason().isRequiresAction()) break;
}
```

*Case 1: the tool-use event's evaluated permission is `ASK`.* `approve` is consulted, and `confirm` receives `call.id()` with the verdict while that same event is being handled.

*Case 2: the evaluated permission is anything else.* No confirmation is sent for that call.

*Case 3: a call pauses and nobody is watching.* The verdict is a denial. The approval logic belongs to the developer, who may ask a person or apply a rule, so this case checks the team's code rather than the SDK.

*Case 4: the session goes idle and `isRequiresAction()` returns true.* The stop reason is `requires_action`, meaning the session is waiting on the client. The loop stays on the stream, and the idle branch sends nothing, because paused calls are answered at their own tool-use events.

*Case 5: the session goes idle and `isRequiresAction()` returns false.* The loop executes `break`.

Cases 1 and 4 are best run as a sequence, with an `ASK` call followed by a `requires_action` idle event, to show that the answer came from the tool-use branch.